Reaching customers who already build on Claude, and giving those who hold an Anthropic commitment a faster way to buy, are the two benefits Anthropic names for software sellers such as Vercel and Snowflake. The channel offering them is Claude Marketplace, where customers can put part of their commitment toward partner tools. When Anthropic wrote about it on September 23, 2026, that use of a commitment remained in limited preview.